**To hand work from a Claude Code plugin command to one of the plugin's agents, I need a special frontmatter field, don't I?**

Not in the "Agent Integration" pattern shown by the plugin-dev command-development skill in Anthropic's claude-plugins-official repository. There the command delegates a complex task by naming the plugin agent in the prompt text. The example `commands/deep-review.md` has only `description` and `argument-hint` in its frontmatter:

```markdown
---
description: Deep code review using plugin agent
argument-hint: [file-or-directory]
---

Initiate comprehensive code review of @$1 using the code-reviewer agent.
```

Here `@$1` references the file or directory passed as the first argument. The command closes with a note on the mechanism: "This uses the Task tool to launch the plugin's code-reviewer agent for thorough analysis."